Readers of a latency report need to tell which claims were measured and which were only estimated. For Claude API workloads, the form of the claim carries that distinction. Anything expressed in seconds must come from timing. A change still waiting to be timed, perhaps because the billed baseline run has not been approved, is ranked without any such number, using the sizes largest / medium / small.